Engine warnings from a bus fleet flow to a maintenance-planning agent all day. Before forwarding each one, the developer's service checks the session's status in a loop and holds the warning until the agent looks free.

The status loop can go. In Claude Managed Agents (beta), the Python or TypeScript call `client.beta.sessions.events.send()` enqueues events at any time, with no particular session status required, and queued user events are processed in order.

What the service does need to handle is two exceptions: a call waiting on the client (`stop_reason: requires_action`) and a pause at the session's budget (`budget_reached`). In those states only settle events go through, namely `user.tool_confirmation`, `user.tool_result`, `user.custom_tool_result` and `user.interrupt`, and a `user.message` is a 400. Async tools relax the first case: a session waiting on the client usually takes a `user.message` too.